The Microsoft Entra portal has just rejected the address that Paulo typed in. He administers identity for an architecture firm and is preparing developers to sign in to the firm's gateway from the command line.

What he is registering is the redirect URI for Claude Code in the terminal, needed when the Enterprise Admin Console's connection signs developers in to a gateway through an identity provider. In Microsoft Entra ID, the URI is:

```
http://127.0.0.1/gateway-sign-in/callback
```

It goes under **Mobile and desktop applications**, in the application already registered for the same sign-in in Claude Desktop. When the portal refuses the address, Paulo adds it in the app manifest instead, as a redirect URI for a public client (mobile and desktop). He leaves the Claude Desktop URI in place. If his **Redirect host** were `localhost`, he would use `localhost` in place of `127.0.0.1`.